Sending a user two notifications for one idle session is the kind of bug that appears when a Claude Managed Agents webhook is retried and the receiver treats the retry as new. Preventing it takes a value that belongs to the event and survives every redelivery. The payload's top-level `id`, a string like `whe_9d5c1f7e...`, has that property: it is assigned per event, and Anthropic sends it unchanged on each retry. The receiving server stores each `id` it has handled, and when one arrives again it acknowledges the request with a 2xx status and does no further work.